**Q: One of our engineers doesn't want PR Steward touching her pull requests. Can I opt her out? She's also planning to rename her GitHub account soon, if that matters.**

Yes. On the **Claude Ship** page in your organization settings, add her GitHub username to **Excluded users**, under the **Steward** switch, and PR Steward skips her as an author.

The rename does matter. When someone listed under **Excluded users** or **Runs for** (the setting for whose pull requests PR Steward works on) changes their GitHub username, add the new username to the same list. Until you do, PR Steward can start on an excluded person's pull requests, and it doesn't start on the pull requests of a person listed under **Runs for**.